**Attributing a scripted Claude Tag change**

When a program rather than a person in claude.ai changes Claude Tag, the Activity Feed attributes the event to the key that the program used. The event gives the ID of the Enterprise Admin API key, which begins with `apikey_`, and its actor is an `api_actor`. This holds for events from the Claude Tag API, a beta offered only to Claude Enterprise organizations.